**Offsetting a paid speed option with a smaller model**

Savings elsewhere in a configuration can make room for a speed option that would otherwise break the cost limit per task. Moving to a smaller Claude model is one example. If the pair could keep the total inside the limit, a latency sweep on the Claude API tests fast mode as its fourth axis. A limit that already admits it, or a user asking what it buys, also brings it in. Lacking a promising pairing, fast mode is reported as untried for being above the limit, priced from the Fast Mode documentation.